Twelve connectors, one per city, make up a public-transit alert product, and all their servers use the same OAuth client ID. The developer tries to send them to Anthropic from a project workspace in the Claude Console, and the request fails.

Review requests for sign-up from your connector (the **Continue with Claude** dialog box, Signing in with Claude beta) fail outside the organization's default workspace. She switches to it, opens the app's **Settings** tab, and clicks **Submit for review** under **Connectors**. The **Submit connectors for review** dialog box accepts up to 10 connectors whose servers use that app's client ID, so two cities stay out of this request, which then counts as an open review.

The Console might also allow submitting connectors with the app's own review. Some changes and data settings block or cancel a request.